`web_search_20260209`, like each later version of the Claude API's server-side web search tool, lists code execution in its `allowed_callers` by default. The default has a visible effect on responses. A `code_execution_tool_result` block, which holds code execution output, is possible whenever another tool in the request lists code execution that way. Requests that use these web search versions meet the condition without any change to their settings, so their responses can include that block.